**"No context penalty" for large Skill files**

"No context penalty" describes how Agent Skills treat bundled reference files, data and documentation. Such material consumes no context tokens until Claude actually reads it. An author can therefore include complete API docs, extensive examples and large datasets in the Skill's directory. The exemption ends on access: a file that Claude reads does consume context tokens from that point.